**Memo to the architecture group: where Claude Fable 5.2 fits in our model lineup**

**Default.** New services begin on the latest Claude Opus model, which is the recommended starting place for most workloads. A team proposing Claude Fable 5.2 should bring eval results showing that a Claude Opus model, run at higher effort, still falls short of the requirements. Claude Fable 5.2 targets demanding reasoning and long-horizon agentic work, so our multi-stage codebase migration agent is a plausible candidate.

**Access.** Any Claude API customer can call `claude-fable-5-2`. Its counterpart, `claude-mythos-5-2`, offers the same capabilities, but it is available to organizations verified through one of Anthropic's verification programs; the Cyber Verification Program is one example. Plan around Claude Fable 5.2 unless we hold that verification.

**Sizing.** Both models have these specs:

- The context window is 1M tokens, and that figure is the default as well as the maximum.
- Output can reach 128k tokens.
- Tokens are counted with the tokenizer that arrived with Claude Opus 4.7.
- Adaptive thinking is always on. The effort parameter sets how deeply the model thinks.

**Migration work.** On these two models, a request gets a 400 error if content ahead of a thinking block (the model's stored reasoning) changed after the block was produced. This test is called the prefix check. Products whose requests come from Claude Managed Agents, the Claude Agent SDK, Claude Code or claude.ai need no changes for it. Services that assemble their own requests and modify the system prompt, tools or history mid-conversation must schedule testing before leaving Claude Fable 5.1 or Claude Mythos 5.1.